**Exact condition block for the encrypt/decrypt statement in the Claude Platform on AWS CMEK policy? And does the describe statement get a copy?**

In the sample AWS KMS key policy for customer-managed encryption keys (CMEK), the crypto statement (`kms:Encrypt`, `kms:Decrypt`, `kms:GenerateDataKey`) has two entries:

```json
"Condition": {
  "StringEquals": {
    "kms:EncryptionContext:anthropic:compartment_uuid": ["<COMPARTMENT_UUID>"]
  },
  "ArnLike": {
    "aws:SourceArn": "arn:aws:aws-external-anthropic:*:<AWS_ACCOUNT_ID>:workspace/*"
  }
}
```

Put the workspace's compartment ID in place of `<COMPARTMENT_UUID>`, and the ID of the AWS account that hosts your organization in place of `<AWS_ACCOUNT_ID>`.

The `kms:DescribeKey` statement isn't a full copy. It has the same `ArnLike` entry and no `StringEquals` entry, so in the sample the compartment ID list limits encryption and decryption, while the describe call is limited to workspaces in your organization's AWS account.